When a TypeScript script iterates over the Claude Agent SDK's `query()` directly at file level, with no enclosing async function, it relies on top-level `await`:

```typescript
import { query } from "@anthropic-ai/claude-agent-sdk";

const prompt = process.env.TASK_PROMPT!;
for await (const message of query({ prompt, options: { maxTurns: 20 } })) {
  console.log(message);
}
```

A script written like this needs one of two settings. You can give the file the `.mts` extension, or you can add `"type": "module"` to the project's `package.json`.